**Translating a TypeScript or Ruby compaction example to Python**

A developer who copies a client-side compaction setup (beta) from TypeScript or Ruby into the Claude API's Python SDK will find it does not carry over on v1.0 or any later release: that tool runner has no support for `compaction_control`. Python code can keep the tool runner and have the conversation compacted on the server once a token threshold is reached. To do so, the request's `context_management` parameter includes the `compact_20260112` edit.